# Worked Example: Accounting for All 20 LSEG Connector Tools

The LSEG Connector's listing in the Claude marketplace names 20 tools for London Stock Exchange Group (LSEG) market data and analytics. Sorting them by name shows how the total is reached. Some tools fit two groups, so each is counted only the first time that it appears.

**Step 1: bonds and fixed income.** Fixed income covers bonds and similar debt instruments. Five tools belong here: `bond_price`, `bond_future_price`, `fixed_income_bond_reference`, `fixed_income_risk_analytics` and `yieldbook_scenario_calculation`. The running total is 5.

**Step 2: options, swaps and volatility surfaces.** This group holds `option_value` and `ir_swap`, together with both volatility surface tools, `fx_vol_surface` and `equity_vol_surface`. A volatility surface maps implied volatility by option strike and expiry. Four more tools bring the total to 9.

**Step 3: curves.** Adding `interest_rate_curve`, `credit_curve`, `inflation_curve` and `fx_forward_curve` raises the count to 13.

**Step 4: remaining foreign exchange tools.** Four names start with `fx_`, but `fx_vol_surface` and `fx_forward_curve` were already counted. Only `fx_spot_price` and `fx_forward_price` are new, which makes 15.

**Step 5: the `qa_` tools.** Consensus, macroeconomic and company fundamentals tools appear as `qa_ibes_consensus`, `qa_macroeconomic` and `qa_company_fundamentals`, for a total of 18.

**Step 6: headlines and historical pricing.** With `insight_headlines` and `tscc_historical_pricing_summaries`, the count reaches 20.

The sum is 5 + 4 + 4 + 2 + 3 + 2 = 20. These groupings are inferred from the tool names, since the marketplace page presents the tools in one ungrouped list.